Someone on a Pro, Max, Ultra, Team, or Enterprise plan can see where they stand against their plan limits from inside the Claude Code VS Code extension. The limits appear as bars, together with a breakdown of what counts against them. This view is tied to signing in with a claude.ai subscription; other sign-ins, such as an API key, get different figures. The command that brings it up is `/usage`, typed in the prompt box of the chat panel.